The marketing-campaigns skill belongs to the merchant agent in the GitHub repository anthropics/commerce-agents and lives at `merchant-agent/skills/marketing-campaigns/SKILL.md`. It covers four jobs: drafting campaigns and ads as staged drafts, choosing audiences and placements by intent, allocating budget across campaigns, and reviewing campaign results with their attribution caveats. The drafts it names are acquisition and seasonal pushes, win-backs, and pre-arrival, presale and last-call sends. Its description states that it is not needed for listing copy or for overall performance questions.